**Smallest working Claude call in C#?**

*Namespaces, client, request. What's the skeleton?*

Import `Anthropic` and `Anthropic.Models.Messages`, construct an `AnthropicClient`, and await `client.Messages.Create` with a `MessageCreateParams`. Here is a request to `claude-opus-5-6` using the Anthropic C# SDK:

```csharp
using System;
using Anthropic;
using Anthropic.Models.Messages;

AnthropicClient client = new();

var response = await client.Messages.Create(new MessageCreateParams
{
    Model = "claude-opus-5-6",
    MaxTokens = 1024,
    Messages = [new UserMessageParam { Content = "What color is the sky?" }],
});

Console.WriteLine(response.ID);
```

The parameters object sets three things: `Model` names the model, `MaxTokens` is set to 1024, and `Messages` holds the conversation, which in this case is one `UserMessageParam`. To send images or documents, keep this skeleton and give that message's `Content` a `new List<ContentBlockParam> { ... }` in place of the string.